**Q: Can I just hand my existing tool-calling agent loop to the Claude Batch API and collect the results later?**

Not as it stands. The Batch API, which defers non-interactive work to an asynchronous queue, requires independent, single-shot requests. A synchronous agent loop is the opposite, since each turn depends on the last tool result. To batch the work you have to change the shape of the task. The Claude Cookbook's cost-optimization guide (August 9, 2026) does this for a claims agent by fetching every record in advance and placing them all in one request per claim, so the model can decide without further retrieval turns.